`/showcase` is a page served by every web app in the examples of Anthropic's anthropics/commerce-agents repository. It renders each of that app's components from `lib/showcase-fixtures.ts`, and it needs neither the API nor an API key. When a demo is up, the launcher script `run_demo.py` prints the storefront's showcase URL. The examples README advises opening the page when changing a component.